**Q: We've locked down who can connect to our self-hosted Claude Managed Agents database. Does the second database I create during a restore need the same treatment?**

It does, and you have to apply it yourself. A restore loads the backup into a newly created PostgreSQL database (`<database>_restored`, where `<database>` is your current database's name). Every PostgreSQL role is able to connect to a new database, and from there it can read the live session text that the database holds.

So if your current database restricts `CONNECT`, or has default privileges configured, set up those same settings on the second database. Do it immediately after you create that database.